Priya runs platform engineering at a logistics firm, and she hands every new developer a credential for the company's LLM gateway. She would rather have them sign in with the work accounts they already use for everything else.

Claude Code has a setting for this, `inferenceIdpOidc`. It has developers sign in to an organization's LLM gateway with their company accounts. The value is an object that describes the identity provider, including the required `clientId` field, and the key has Managed scope, so an administrator deploys it. Priya first needs to check versions across her fleet, because the key requires Claude Code v2.1.347 or later.

Her current arrangement is the default one. `inferenceIdpOidc` is unset unless someone configures it, and while it is unset, developers authenticate with a gateway credential.